Implementers whose MCP (Model Context Protocol) servers send sampling, elicitation or roots requests with no originating client request were given advance warning that future protocol versions will not be compatible with that usage. The warning took the form of a proposal, intended as a public notice of the request-association change before those versions arrived. That proposal is SEP-2260, created on 2026-02-16. It does not reflect changes made to the protocol after it became Final.